Matching the old program's behavior is the last stage of a migration run with the Claude Code Migration Kit. That sixth step works through the inherited test suite's failures or builds a parity referee that compares against the old code, with `prompts/06-post-parity.md` coming after the gate. A cheaper end-to-end proof precedes it in step five, "run it": hello world first, smoke tests next. The four earlier steps, in order, are creating the map and the rules, stress-testing the rules, translating everything, and compiling.